**How to Start Using Sourcegraph from Claude Code**

The Sourcegraph plugin, found in the Claude plugin marketplace, brings Sourcegraph MCP into Claude Code so that you can search code, navigate it, look through its history and run Deep Search across all your repositories. The steps below cover setup and the plugin's two listed slash commands.

**Step 1: Set two environment variables.** Both are set before you try any command or prompt:

```
SOURCEGRAPH_ENDPOINT
SOURCEGRAPH_ACCESS_TOKEN
```

**Step 2: Run a search.** The search command is:

```
/sourcegraph:sg-search
```

It runs a Sourcegraph search and accepts either of two input styles, natural language or keyword syntax. The plugin's marketplace listing gives this natural-language example: "find all callers of parseConfig across our Go services".

**Step 3: Look at a file.** When you want to understand one particular file, use:

```
/sourcegraph:sg-file
```

This command retrieves a file from any repository and summarizes it. Along with the summary, it highlights the file's key symbols and suggests related files to explore.

**Step 4: Combine the two.** One way to use the commands together is to search first and read second. After searching for the callers of `parseConfig`, you could pick a file of interest, fetch it with `/sourcegraph:sg-file`, and continue with the related files that the command suggests.